A TypeScript programmer is adding arguments to a tool in the healthcare plugin's documents server: a fixed-length pair of values and a field that may be left empty. She reaches for the zod helpers she normally uses to declare schemas.

Some of them would cause trouble. The server's tool schemas must be JSON Schema draft 2020-12, and the contracts `verify` skill in anthropics/healthcare names two zod idioms that silently emit the older draft-07:

- `z.tuple([...])` produces array-form `items`. The replacement is `z.array().length(n)`.
- `z.union([...])` or `.nullish()` on primitives produces `type: [...]`. The replacement is `.optional()` or a single type.

So her pair becomes an array with a fixed length, and her empty-able field becomes `.optional()`. The wrong form gives no server error; it surfaces only when an agent spawns, as "agent terminated early: input_schema is invalid".